A bridge-bidding trainer walks players through long hands and relies on Claude's thinking from earlier turns staying valid. Its developer is adding summaries to shorten sessions and asks what could break that thinking.

On-demand compaction (Claude API beta, header `compact-2026-09-04`) replaces old messages with a signed `compaction` block. On models with preserved thinking, three slips invalidate thinking:

- **Omitting the block from a later request** invalidates thinking since the swap. Earlier thinking goes too, unless the full history is resent.
- **Keeping summarized messages after the block** invalidates the thinking already inside those messages and the thinking after them.
- **Sending the compaction request with a different system prompt or different tools** invalidates thinking in any turns the app keeps.

The first two can pass without an API error. The trainer should reuse its normal system prompt and tools when compacting, remove exactly the summarized messages, and send the block first every time.